Putting a Zoom meeting inside an application's own interface is a job for the Meeting SDK, and a flow built only on REST and a `join_url` is the wrong answer to it. Once someone has asked for SDK embed or join behavior, routing is meant to remain on the SDK side. This rule sends such requests to `zoom-meeting-sdk`, and it comes from the "SDK vs REST Routing Matrix (Hard Stop)" in `zoom-general`, a skill of the partner-built Zoom plugin for Claude in `anthropics/knowledge-work-plugins`.